The rubber-stamp fraction is a weekly metric in Anthropic's On-Call Kit, where Claude posts incident diagnoses and a human decides what to do. It is the share of the week's diagnoses that a human acted on without any recorded verification step. A diagnosis counts when no evidence link was clicked, nobody pushed back, and no independent check was noted in-thread. The kit trends the figure in the weekly handoff beside false pages.